**Reviewer questions about the Claude Tag gateway sample**

These answers concern the Claude Tag Custom Gateway sample in anthropics/claude-tag-wif-gateway-sample, an unmaintained reference gateway that validates Claude Tag tokens.

**Why are `/docs`, `/redoc` and `/openapi.json` unavailable?** The sample turns off these FastAPI documentation and OpenAPI routes to avoid publishing its route list.

**Does a trailing slash cause a redirect?** No. `/list-services` and `/services/{name}` respond directly in both forms, because a redirect would name the address the gateway sees, which may not be the one the agent called.

**What is `wimse://`?** It is the subject prefix, the IETF WIMSE working group's Workload Identifier URI form (draft-ietf-wimse-identifier), kept as one named constant in `gateway/constants.py`. The gateway checks the scheme, and a subject pin matches the whole identifier exactly, as the draft specifies. The optional `organization_principals` mapping is a deliberate exception, matching one organization's complete prefix anchored at `/agent/`. The optional channel mapping does not match the identifier.

**Which key-handling gaps are accepted?** The key-set URL in the issuer's discovery document is fetched from any HTTPS host, with no pin to the issuer's host. Also, an emptied key set takes effect late: earlier keys verify tokens until the key age limit (`MAX_KEY_AGE_SECONDS`), and then 503 follows until the issuer publishes a usable key.

**What remains before production?** The README's minimum is TLS termination in front of the gateway, rate limiting, a searchable destination for the authorization log, a key age limit suited to your risk, a base image pinned by digest, and your own security review. It also says to consider hash-pinned installs. `requirements.txt` has exact pins, and the lock file adds hashes for the full tree:

```bash
pip install --require-hashes -r requirements.lock.txt
```